Security teams that track work in Slack, Jira, or another ticketing system can receive vulnerability findings there through webhooks. For tracking and audit, the results are also available as CSV or Markdown exports. Triage decisions remain visible wherever the team works, because documented dismissals carry forward. These integration features are part of Anthropic's Claude Security.